**I thought the Cyber Verification Program applied automatically, but one of my Claude Console workspaces doesn't have it. What's missing?**

It does apply automatically, but only to workspaces that meet its requirements, and data retention is one to check. For a workspace to qualify for the Cyber Verification Program, data retention has to be turned on for that workspace. As an organization Admin, open the workspace, go to Manage, then Privacy controls, and turn on data retention. After that, select "Rerun." You can confirm what is unmet in the Qualifications panel under "Manage," then "Programs." When the workspace qualifies, the program shows Active.